Developers working on a Zoom Meeting SDK for Windows project should be able to change the `sdk_jwt`, `meeting_number` and `passcode` values without searching through File Explorer. For that reason the file containing them has to appear in Visual Studio's Solution Explorer, where it can be edited directly. The file is `config.json`, and the requirement is set by the `zoom-meeting-sdk-windows` skill in the Zoom plugin of Anthropic's `knowledge-work-plugins` repository.